**Q: I administer our Claude for Government deployment. Do I set the `claudeAiImport` keys to let staff move Claude Desktop data to new computers?**

No. Those keys are what other deployments set. In Claude for Government, a switch takes their place. A tenant administrator or organization owner opens the admin portal, goes to **Settings > Config > Product availability**, and turns on **Export and import between computers**. Members can then export a zip file and import it elsewhere, provided both computers run Claude Desktop 6.6395.0 or later on the same operating system and are signed in to the same tenant, which is your agency's deployment. Skills, scheduled tasks, plugins, and local MCP servers each need their own switch turned on as well.